A personal fitness coach app holds one conversation per user for months. It condensed the early weeks once, and now the history has grown large again. The developer considers keeping a stack of summaries, one per month.

On-demand compaction on the Claude API (beta, header `compact-2026-09-04`) needs no stack. A conversation that already opens with a `compaction` block, the signed summary from an earlier request, can be sent with `compaction` again. The resulting block covers the previous summary plus everything that followed it. Later requests send the newest block alone, since each request carries exactly one.

In the Python SDK, `history` below already begins with the old block:

```python
summary = client.beta.messages.create(
    model="claude-opus-5-6",
    max_tokens=16000,
    betas=["compact-2026-09-04"],
    messages=history,
    compaction={"type": "summarize"},
)
if summary.stop_reason == "compaction":
    history = [{"role": "assistant", "content": summary.content}]
```

The assignment discards the old block along with the summarized turns.